A data engineer asks Claude Code to run a long import script in the background while she keeps working in VS Code. She is used to such commands hitting a time limit, so she launches long jobs from a separate terminal herself.

That workaround is unnecessary in her editor from Claude Code 2.1.288. The release, dated October 2, 2026, changed the background command time limit to apply only in unattended sessions. Terminal, desktop app and VS Code sessions were left with no limit.

Unattended sessions are those run with `-p`, through the Agent SDK, in CI or in the cloud, and they keep the limit. The import she starts from VS Code can therefore run as long as it needs, but the same command remains subject to the time limit when her nightly CI job or a cloud session runs it in the background.